A trust specialist at a wealth firm needs alternative investment figures for one account, and she cares that the reply says exactly which account it covers. In Anthropic's Claude for Financial Advisors plugin, the file `ask-caisey.md` has Claude close an opening question to CAISey, CAIS's assistant, with an identity request, a fixed sentence asking CAISey to say whom it is answering about. The usual version names only the household. When the subject is an account, the file uses this one instead: "Please name the household and the account you are answering about, and if more than one account matches, list them instead of answering." Her question would also name the account with the word "account" after its name, as the same file requires.